# First response to an Office crash or hang with Claude for M365

Claude for M365 does its work inside the Office app, so a heavy step can leave Excel, PowerPoint, Word or Outlook frozen or closed. This how-to covers an IT admin's first moves after a user reports such a problem.

**1. Get three answers from the user.** Ask for the time of the problem, which Office app was involved, and whether Office closed or stopped responding. The time matters most, because it is the key you use to find the matching entry in every other record.

**2. Get the transcript.** Have the user open the Claude pane, select More options, then select Download Transcript. The downloaded file contains the chat and shows what Claude was doing at the moment the trouble began.

**3. Confirm the event in Reliability Monitor.** On the user's Windows machine, press Windows+R and run:

```text
perfmon /rel
```

Reliability Monitor lays out app crashes and hangs on a daily timeline. Find the reported day to confirm that the problem happened, then look across other days to see how often it repeats.

**4. Continue through the remaining records in order.** After the user's report and Reliability Monitor come Event Viewer, Windows Error Reporting files, the Office Telemetry Log, and finally your OpenTelemetry collector.

The Windows records (Reliability Monitor, Event Viewer and Windows Error Reporting) and the Office record (the Telemetry Log) exist on Windows only. Step 3 therefore applies only when the user runs Office on Windows.